**List Project Tag Keys with curl**

List Project Tag Keys, a Claude Admin API endpoint in beta for eligible Claude Enterprise organizations, can be called with curl as shown below. The request sends three headers: `anthropic-version`, the required `anthropic-beta` header, and `Authorization` with a bearer token. The key in `$ANTHROPIC_API_KEY` must be an organization-level Admin API key with the `read:project_tags` scope.

```bash
curl https://api.anthropic.com/v1/organizations/apps/project_tag_keys \
    -H 'anthropic-version: 2026-10-21' \
    -H 'anthropic-beta: ce-project-tags-2026-10-09' \
    -H "Authorization: Bearer $ANTHROPIC_API_KEY"
```